A Claude Desktop user in a Team or Enterprise organization may see a message naming desktop extensions that have been turned off, while the extensions themselves remain installed. This is what the app does with installed extensions that the organization hasn't permitted. The behavior comes from the desktop extension allowlist: after an Owner enables it, the app switches off every installed extension that is missing from the list.